End is the key that restarts live following in the terminal view of `ant beta:sessions connect` (`ant` CLI 1.32.0 or later). The view normally follows a Claude Managed Agents session's transcript as the agent works, but scrolling up pauses that following. You scroll through the transcript with Page Up and Page Down, then press End to return to tracking new activity.